**The wait_20261101 tool**

`wait_20261101` is a tool that developers add to `tools` when they use async tools on Anthropic's Messages API. Its job is to let Claude wait when it has nothing else to do. The identifier is:

```
wait_20261101
```

Async tools allow an app to mark a tool result `"status": "running"` and send the final result in a later message, so that Claude can continue working in between. If Claude runs out of other work before then, this tool lets it wait. The feature applies to Claude Opus 4.8 and newer models.